# Placeholders in MCP Inspector load tests

When a load test sends one fixed argument thousands of times, a server that caches results or dedupes identical requests looks far faster than it would under real traffic. The MCP Inspector offers two remedies that can be combined: placeholders and an arguments file (`--load-args-file`). A placeholder is a token in double braces that the Inspector fills in for each call.

| Placeholder | Value sent |
| - | - |
| `{{seq}}` | The call's number in start order, beginning at `1` |
| `{{worker}}` | The index of the calling worker, beginning at `0` |
| `{{uuid}}` | A new random v4 UUID |
| `{{rand:<min>-<max>}}` | A random integer between `min` and `max`, both included |

Substitution happens only in a `--load` run. It applies to any string value of a call's arguments: `--tool-arg`, `--tool-args-json`, a row of an args file, and the `args` and `uri` of a scenario step. Other text in double braces passes through as written, so an argument that is itself a template arrives intact.

```bash
mcp-inspector --cli <server> --method tools/call --tool-name lookup \
  --tool-arg id=user-{{seq}} --tool-arg page={{rand:1-50}} --load --load-requests 1000
```

This command gives every call a distinct `id` and a random `page` from 1 to 50. The two values differ in type. `page` consists of exactly one numeric placeholder, so it is sent as a number and an integer-typed argument receives an integer. `id` embeds its placeholder in other text and is sent as a string.

A `--tool-arg` value without any placeholder follows the tool's `inputSchema`, as it does in a single `tools/call`: `zip=10001` reaches a string-typed property as `"10001"`.

Reversed or out-of-range bounds in `{{rand:…}}` exit `1` (`load_args_invalid`) before anything connects.